Whether an organization can list its plugin marketplaces programmatically depends on what kind of organization it is. A Claude Platform (Claude Console) organization cannot, and neither can one with HIPAA readiness turned on. Access is limited to Claude Enterprise organizations. This restriction belongs to the Plugins API as a whole, so it governs `GET /v1/organizations/plugin_marketplaces`, the List Plugin Marketplaces endpoint, as well.